Statelessness is the default mode of the Claude Messages API. The API doesn't carry a conversation from one call to the next, so the `messages` array of every request holds the full history: each earlier `user` and `assistant` turn, followed by the new one. Message threads, a beta feature, are the exception. With a thread, the API can keep the conversation, and later requests send only the new messages. A thread is best-effort and short-lived, so the application still stores the whole conversation on its own side.